Reviewing C# code that uses Claude Managed Agents, a reader might look for the line that sets the beta header and find none. Its absence is correct: the feature is in beta, and the SDK methods attach the header themselves. The sign that a call gets this treatment is its path, since the Managed Agents methods sit under `client.Beta`.

```csharp
var environment = await client.Beta.Environments.Create(new()
{
    Name = "my-dev-env",
    Config = new BetaCloudConfigParams { Networking = new BetaLimitedNetworkParams() },
});
```